**How long will the Anthropic Rust SDK wait on a request before giving up, and can I shorten that?**

The default in the Anthropic Rust SDK (currently in beta) is 10 minutes per request. The `timeout()` method changes it, and you can call it in two places. On the client builder, it becomes the default for every request that client sends. Chained onto a single call before `.await`, it applies to that request alone.

```rust
// Every request from this client:
let client = ClientBuilder::from_env()
    .timeout(Duration::from_mins(1))
    .build()?;

// One request, with params built by MessageCreateParams::builder():
let message = client
    .messages()
    .create(params)
    .timeout(Duration::from_secs(20))
    .await?;
```

The first form gives all requests a one-minute limit, and the second gives this particular Messages call 20 seconds.